**Q:** Two doubts about `oauth_connections.data` on a Claude user profile. Is it only there while the customer is linked? And can I assume it holds everything?

**A:** No on both counts. In Claude Platform OAuth linked billing (beta), the response to `GET /v1/user_profiles/{id}` with your client ID in `oauth_app_id` includes `oauth_connections.data` for any status: `connected`, `disconnected` or `not_connected`. It lists that profile's connections to your app, a connection being the record that ties the customer's Claude organization to the profile. The list is capped at 100 entries. Check `truncated` before treating it as complete, since that field is set when the list might be missing some connections.